The Claude Admin API's connector endpoints cover blocks on connectors in both directions: an admin can set a block and can remove one. These actions sit alongside listing connectors and approving or denying connector requests. Anthropic announced the endpoints on December 9, 2026. They are in beta on Enterprise plans, and HIPAA organizations aren't included.